Progression from Key Stage 1 through Key Stage 4 is planned into the lessons and resources, cross-curricular links join the subjects, and no subject of England's national curriculum is left out across those phases. These are the claims that the Claude marketplace listing makes about the library that Claude can access through the Oak National Academy connector.